Tobias builds internal tools at a publishing house and has three kinds of secrets on his list: a value substituted into an agent's outbound requests, an OAuth access token for an MCP server, and a fixed bearer token for another MCP server. He asks whether Terraform has a form for each kind.

In the Anthropic Terraform provider, the `anthropic_beta_vault_credential` resource manages a credential stored in a vault, and its required `auth` attribute holds the authentication configuration. Inside `auth` there are three optional nested configurations: `environment_variable`, `mcp_oauth` and `static_bearer`.

Tobias's request secret fits `environment_variable`, which takes `secret_name` and `secret_value_wo`. The OAuth token fits `mcp_oauth`, whose `access_token_wo` is the OAuth access token sent to the MCP server. The fixed token fits `static_bearer`, which takes `token_wo`, `token_wo_version` and `mcp_server_url`.